**Q: We pin an older Claude Code version and lean on auto mode a lot. Someone mentioned a February 2027 deadline. Do we need to do anything?**

Yes, two things. To keep Claude Code's auto mode working from February 16, 2027, update Claude Code to v2.1.345 or later, and check that your sessions use server-side classifier review. Auto mode relies on a classifier model that reviews actions in place of routine permission prompts, and with server-side review Claude Code asks the server to check the actions sent for review.

If you skip these steps, actions that auto mode would check can instead produce a permission prompt or a denial. A version pinned below v2.1.345 therefore needs to move up before that date.